A Claude Code conversation in VS Code may start in Manual although `claudeCode.initialPermissionMode` or `permissions.defaultMode` says `bypassPermissions`. The mode indicator at the bottom of the prompt box will also lack a Bypass permissions entry. Both symptoms mean the extension setting **Allow dangerously skip permissions** is off. Because that mode lets almost every action run unprompted, keep it to isolated containers and VMs. Manual is also where a conversation lands when Auto would have been its starting mode but auto mode isn't available.